**Runbook: throttling web search and batch traffic in a sandbox workspace**

Use this procedure to hold down a sandbox workspace on Claude Platform with the Rate Limits API and the Python SDK. It needs Admin API credentials and doesn't apply to Claude Platform on AWS, where setting workspace limits is unavailable.

1. **Know the one setting per group.** A `web_search` group can be given `tool_uses_per_second` and nothing else. A `batch` group can be given `requests_per_minute` and nothing else.

2. **Look up the group.** The update needs a `rate_limit_id`: the top-level `id` of the entry from the organization endpoint, or the `rate_limit_id` field from the workspace list. Don't use the `rlg_` value inside `group`.

3. **Apply the override.**

```python
client = anthropic.Anthropic()
workspace = "wrkspc_01JwQvzr7rXLA5AGx3HKfFUJ"

for entry in client.organization.rate_limits.list(group_type="web_search"):
    client.organization.workspaces.rate_limits.update(
        entry.id,
        workspace_id=workspace,
        limits=[{"type": "tool_uses_per_second", "value": 5}],
    )
```

For batch, filter on `"batch"` and send `requests_per_minute`.

4. **Leave read-only types out.** The batch entry may display `enqueued_batch_requests`. That type can be read but not written. Including it gets a 400, and since the API validates the full request first, a valid `requests_per_minute` entry sent beside it is discarded too.

5. **Compare with `org_limit`.** The response shows the organization's value there. An override above it is saved, yet the lower figure is what gets enforced, so a throttle only bites when it sits below `org_limit`.

6. **Wait.** Allow about an hour; the old values hold until the change takes effect.

**Rollback.** Send the same type with `"value": None`. Clearing is looser than setting: any settable limiter type may be cleared on any `model_group`, `web_search`, or `batch` group.